**Q: Sometimes Claude's reply gets cut off partway through a content block, and I'm left guessing whether the turn can be picked up again. Does the API have anything for that?**

The beta Claude API has a `resumption` parameter, which also appears in the `params` of Message Batch requests. Turn it on like this:

```json
{"resumption": {"type": "enabled"}}
```

With it enabled, a response that stops at `max_tokens`, the server timeout, `pause_turn` or a refusal omits any incomplete block from `content`. Check `stop_details.resumption` to learn whether a token continues the turn. After a refusal, that token is meant for another model, not the one that refused. You have to opt in, since the default is `{"type": "disabled"}`, which returns no token.